Why would the Claude Messages API pass over a backup model after a refusal? One thing to check is whether the request runs on a message thread, because the API might skip a fallback model there. Threads can be in play even when a developer never asked for one: the beta tool runner in Anthropic's SDK uses a thread by default. The caveat is part of server-side fallback, the beta feature that reruns declined requests on another model.